A demo that sends one prompt to a Claude Managed Agents session (beta) and prints the answer works well as a shell loop around Anthropic's `ant` CLI, and so does poking at a session interactively. The choice changes when the script grows into product code. Once it must act on `agent.custom_tool_use` or `agent.tool_use` events, recover its connection after a drop, or compare what it streamed with `events.list` to discard duplicates, the code belongs in an application written with an Anthropic SDK.